**`POST /rest/api/space/{key}/permission` (Confluence Cloud v1)**

`POST /rest/api/space/{key}/permission` grants a permission on the Confluence Cloud space whose key is `{key}`. Its body names a `subject`, which is a user or a group with an identifier, and an `operation`, which has a `key` such as `read` or `create` and a `target` of `space`, `page` or `blogpost`. A grant is revoked with `DELETE /rest/api/space/{key}/permission/{id}`. The confluence-api skill in Anthropic's claude-tag-plugins repository gives the body shape as:

```
{"subject":{"type":"user"|"group","identifier"},
 "operation":{"key":"read"|"create"|...,"target":"space"|"page"|"blogpost"}}
```